The `agent.tool_execution` table, in the guide "Configure a custom OpenTelemetry collector", lists the Claude for M365 trace fields about Claude's scripts and failed tool calls, such as whether an Excel script's text contains `.charts` and which Office API error code a failed call reported. These fields go wherever the add-in sends its other traces. A collector named in an administrator-managed settings document also gets them on log records, even with traces off.